A tutoring software company has an internal tool for answering safety reviews about traffic from the schools that it serves. For one school, submitting an answer fails with a 403 error, and a developer starts looking for a bug in the tool.

The company offers Enterprise Frontier Safeguards (EFS) to its customers on Claude Platform, and the item it is trying to answer is a Safety Case. When a response to a Safety Case returns a 403 error, the question to ask is who reviews that case. If the school reviews that Safety Case from its own bucket, the response belongs to the school, and the company leaves it to them.

The developer therefore confirms whether this school reviews the case from a bucket of its own. If it does, the company's staff stop submitting the response and let the school send it.